Learners in a Spanish conversation app chat with a Claude Opus 5.5 partner that is set up for snappy replies. The developer wants Claude Opus 5.6 but finds that the quick-reply setting isn't offered for it on the app's platform.

That setting is fast mode, and `speed: "fast"` returns an error on a Claude Opus 5.6 request where fast mode isn't available. An application coming from Claude Opus 5.5 or Claude Opus 5 has two choices in that case: use Claude Opus 5.5, or move the request to standard speed.

The first choice leaves this Messages API request as it is:

```json
{
  "model": "claude-opus-5-5",
  "max_tokens": 4096,
  "speed": "fast",
  "messages": [{ "role": "user", "content": "..." }]
}
```

The second changes the model and drops `speed`, along with the `fast-mode-2026-02-01` beta header if it is sent:

```json
{
  "model": "claude-opus-5-6",
  "max_tokens": 4096,
  "messages": [{ "role": "user", "content": "..." }]
}
```